Two questions determine how a company brings its customers onto Enterprise Frontier Safeguards (EFS), which is in beta for customer traffic. Can end users submit open-ended prompts and receive open-ended output? And does the company or the customer hold the encryption key and the bucket that receives safety data? Whatever the answers, the company starts in the same place, with the EFS organization setup. It does this only once, and the work consists of accepting the terms, connecting its bucket, and creating its workspaces.